# FAQ: making a Claude Sonnet 5.5 support chatbot respond sooner

**Why does the first word take so long to appear?**
Check the effort level, which is the main control for how much Claude Sonnet 5.5 thinks. The Claude API default is `high`, the third of `low`, `medium`, `high`, `xhigh`, and `max`. That default suits work that is neither agentic nor latency-sensitive. More effort means a longer pause before the reply begins, so start a chatbot at `medium` or `low` and go up only when answer quality calls for it.

**Can I keep `high` and add "think less" to the system prompt?**
That instruction does not reliably reduce the thinking of Claude Sonnet 5.5. Lowering the effort level is the way to get less thinking.

**Some customer questions are difficult. Can I raise effort for just those?**
Yes, with a per-message effort change, which is in beta. Altering the top-level `effort` value between requests invalidates the prompt cache, while the per-message change preserves it. The new level stays in force on every later turn until another change replaces it, so add a second change to return to your usual level once the difficult question is answered.

**Does that work in every thinking mode?**
It requires adaptive thinking. If the request sends `thinking: {"type": "between_tools"}`, the setting that runs Claude Sonnet 5.5 without up-front thinking, a per-message effort change returns a 400 error.

**Why do some replies end mid-sentence?**
The `max_tokens` limit may have been chosen for a request with no thinking. Claude Sonnet 5.5's thinking counts toward that limit whether or not you receive the thinking content, so the limit has to hold both the thinking and the visible reply.